**How a team should use Claude's analysis of a repository**

When Claude explains code from a repository that you added to a Claude project, the recommended use of that explanation is to open a discussion with your team, so that people's own knowledge is applied alongside it. A teammate might ask Claude how the retry logic behaves and bring the answer to colleagues to talk through. In the best practices for Claude's GitHub integration, this habit is labeled "combine with human expertise."